# Code review: suspending an account through a Claude Platform user profile

A pull request adds a suspension step to a service that keeps one Claude Platform user profile per end customer. The author's first draft planned three changes in one update request: set `enforcement_status` to `banned`, send `null` for a field in `external_user_details` to wipe it, and remove a `trial_cohort` metadata key by resending `metadata` without it. The reviewer left three comments.

**Comment 1: wrong status field.** `enforcement_status` and `enforcement_actions` report restrictions and bans, and Anthropic sets them. If either appears in a create or update request, the API returns a `400`. Our own decision about the account belongs in `external_user_details.account_status`, which is a separate field.

**Comment 2: `null` won't clear a detail.** `POST /v1/user_profiles/{id}` touches only the fields in the request. Each field sent inside `external_user_details` replaces its stored value, as do `name` and `access_type`. There is no way to clear an `external_user_details` value, and `null` gets a `400`.

**Comment 3: omission keeps a metadata key.** Since `metadata` merges per key, a key left out of the request survives unchanged. Sending a key overwrites its value, and sending it with an empty string deletes it.

The revised version, written with the Python SDK, passed review. In it, `profile_id` holds the profile's `uprof_` ID.

```python
client = anthropic.Anthropic()

profile = client.user_profiles.update(
    profile_id,
    external_user_details={"account_status": "suspended"},
    metadata={"trial_cohort": ""},
)
```

This request records the suspension as the organization's decision and removes `trial_cohort` while leaving the other metadata keys in place.